Setup of the desktop extension allowlist in Claude Desktop can interrupt people who already use extensions. Once the allowlist is enabled, the app turns off installed desktop extensions that aren't on it, so a user's extension can be turned off while the list is still being configured. Owners and Primary Owners of Team and Enterprise plans should consider completing the setup during off-hours to minimize this disruption.